Marisol maintains an MCP (Model Context Protocol) server for a small law library, built on v1 of the TypeScript SDK (`@modelcontextprotocol/sdk`). She wants clients to fetch a document by giving its address.

The Node/TypeScript guide in the mcp-builder skill of Anthropic's anthropics/skills repository answers this with resources, which expose data for efficient, URI-based access. That guide covers SDK v1 and is meant only for projects that already depend on it; new servers should follow the v2 guide. Its example passes `server.registerResource()` a config object and an async handler that receives the URI:

```typescript
server.registerResource(
  {
    uri: "file://documents/{name}",
    name: "Document Resource",
    description: "Access documents by name",
    mimeType: "text/plain"
  },
  async (uri: string) => {
    // extract the name from the URI, load the document, return its contents
  }
);
```

The `uri` field holds a template, and `{name}` marks the part that changes from one document to the next.